**Q: My teammate says I should send the `/validate-data` output to stakeholders along with the analysis, instead of keeping it to myself. Is that really the guidance?**

Your teammate is right. The tips in the `/validate-data` skill of Anthropic's Data Analyst plugin say to share the validation output alongside your analysis to build stakeholder confidence.

The skill, which reviews an analysis for accuracy, methodology and potential biases, offers three other tips. Run it before any high-stakes presentation or decision. Sanity-check even quick analyses, since according to the skill "it takes a minute and can save your credibility." If the validation finds issues, fix them and re-validate.